**The Compliance API delete budget**

The delete budget is a separate limit in the Claude Compliance API that belongs to the parent organization. A project delete or a file delete in the new projects experience can exhaust it, and the API then returns 429. It is distinct from the shared limit of 600 requests per minute across `/v1/compliance/*`, so staying under 600 does not rule out this response during a run of deletes.